An app can't require a person to do a new sign-in, and its ID tokens are signed with ES256 by default instead of RS256. These are the two known places where signing in with Claude (in beta) departs from its standards, and you may also skip RFC 9126 pushed authorization requests, which aren't mandatory. The standards in question are OpenID Connect Core 1.0, for the flow and the ID token, and OpenID Connect Discovery 1.0, for the discovery document.